Marcus, a game developer, wrote a Claude Code agent file for planning releases and gave it the tool list `Read, Bash`. When he launches it as his main session with `claude --agent`, it does everything itself and never hands searches to a helper, which fills his conversation with file contents.

Delegation in Claude Code happens through the Agent tool, which spawns subagents, assistants that work in their own context window. When an agent's `tools` list omits `Agent`, that agent can't use the tool to spawn either the built-in subagents or custom ones. That is why Marcus's planner works alone.

Adding `Agent` with no parentheses lets it spawn any subagent without restrictions:

```yaml
tools: Agent, Read, Bash
```

Leaving `Agent` out remains the right choice for an agent that should never start helpers through that tool.